A game studio's lone infrastructure engineer, Tomás, put the team's new sign-in server for Claude Code on a machine with a public IP so that remote artists and programmers could reach it easily. Nobody can log in: `/login` turns the server down.

His server is a Claude apps gateway, Anthropic's self-hosted service that sits between Claude Code and the model provider, and it has to be deployed on a private network. Claude Code's `/login` command refuses a gateway on a public address, because a trusted gateway can push settings that run commands on developer machines.

Tomás should move the gateway behind an internal load balancer or a VPN and give it a hostname that resolves to private IPs only. One exception exists: an organization whose internal network is numbered from public IPv4 space it owns can declare those blocks so that `/login` accepts a gateway there.